**Our commitments are already summarized in the ai-governance-legal CLAUDE.md, so policy-monitor drafts its edits from that summary, doesn't it?**

It doesn't rely on the summary alone. The policy-monitor skill in Anthropic's claude-for-legal repository tells Claude to read the actual AI or acceptable use policy document. Its location is stored in the `## Outputs` section, under **AI policy document**, in `~/.claude/plugins/config/claude-for-legal/ai-governance-legal/CLAUDE.md`. The skill explains the reason directly: the commitments in that config file are a summary, while "the actual document is authoritative for suggesting edits." The summary under `## AI policy commitments` is still loaded as part of the skill's state, but for proposed changes to policy language the real document governs.